**Does batch processing for Claude use a different request format? I'd hate to rewrite all my Python payloads.**

Your payloads carry over. In the Anthropic Python SDK, batch processing sits under `client.messages.batches`, and `create()` accepts a `requests` array. Every item has two keys: `custom_id`, an identifier for that request, and `params`, which takes the same request parameters as the standard Messages API.

```python
from anthropic import Anthropic

client = Anthropic()

client.messages.batches.create(
    requests=[
        {
            "custom_id": "review-1",
            "params": {
                "model": "claude-opus-5-6",
                "max_tokens": 1024,
                "messages": [{"role": "user", "content": "Summarize: great battery, weak speaker."}],
            },
        },
        {
            "custom_id": "review-2",
            "params": {
                "model": "claude-opus-5-6",
                "max_tokens": 1024,
                "messages": [{"role": "user", "content": "Summarize: arrived late, works fine."}],
            },
        },
    ]
)
```

The only rewriting is to wrap each existing payload in `params` and add a `custom_id` beside it.